Reading a Medicare Part B policy in full means seeing its effective dates, its indications and limitations, the criteria for coverage and the documentation it requires. Claude gets whole policy documents with those parts through the detail retrieval tools of the CMS Coverage connector, a category separate from the connector's search tools. Tools in this category include `get_ncd`, `get_nca` and `get_cal`.